Claude Code skills work best for specialized knowledge tied to specific tasks. Good candidates include the code review standards your team follows, the commit message formats you prefer, your organization's brand guidelines, documentation templates for particular types of docs, and debugging checklists for particular frameworks. A skill stores such knowledge in a `SKILL.md` file and loads when a request matches it.